Canvas-based playgrounds, as the playground skill's concept-map template in the Playground plugin describes them, depart from the two-panel split in which controls sit on one side and a live preview on the other. The template's wording is "The interactive visual IS the control". Users drag nodes and draw connections rather than adjusting sliders, and the sidebar has a supporting role, adding toggles and list controls.